A request for a plugin version's `.zip` archive works without any beta header, provided that it sends `anthropic-version`. That version header becomes mandatory whenever the beta header is absent. The optional beta value, still accepted if a client includes it, is `ce-plugins-2026-09-01`, sent in `anthropic-beta`. These rules govern Download Plugin Version Archive (`GET /v1/organizations/plugins/{plugin_id}/versions/{version}/content`) in the Plugins API, which serves Claude Enterprise organizations only.